A deterministic failure against a legacy server is what a modern-only Model Context Protocol (MCP) client gains by probing first on the stdio transport. Such a client supports only per-request-metadata versions and none that require the `initialize` handshake, so it does not need to probe. Specification 2026-07-28 nevertheless marks the step as RECOMMENDED for these clients, and the request to send is `server/discover`.